**I'm new to this. In the Claude Managed Agents orchestrate cookbook, what problem is the agent actually asked to solve, and does the ticket tell it where to look?**

The starting point is `issue_42.json`, a mock bug report in the example data for `CMA_orchestrate_issue_to_pr.py` (anthropics/claude-cookbooks, under `managed_agents/example_data/orchestrate`). It describes a Unicode bug: the text `Café Culture` gets turned into `caf-culture`, with the accented letter dropped. The report is vague enough that the agent can't work from the ticket alone and has to read the code. The defect itself sits in a buggy `slugify()` function among the directory's sample files, which also include failing tests that catch it.